**How much of the output was reasoning?**

Chloe tunes a math-grading agent and wants to know what share of its generated tokens went to thinking. Her guess was to subtract the length of the visible reply from the total.

The Python Agent SDK, version 0.2.150 or later, reports the number as `thinkingTokens` in each `ModelUsage` entry of `ResultMessage.model_usage`; the CLI bundled with that version records it. These tokens are already counted in `outputTokens`, so adding the two would double-count. The key is absent until a turn runs on a Claude Code version that records it, and it isn't declared on the `ModelUsage` TypedDict. Chloe should therefore read it with `.get()` and handle a missing value.

```python
def thinking_share(u):  # u is a ModelUsage entry
    thinking = u.get("thinkingTokens")
    if thinking is None or not u["outputTokens"]:
        return None
    return thinking / u["outputTokens"]
```